**How do I put a plugin back on its marketplace's default?**

*I set an org-wide value by hand last month on Claude Enterprise. Should I just copy the default's value over?*

Copying leaves the plugin with its own setting, so it still wouldn't inherit. Remove the organization-wide setting instead, through the Plugins API's `DELETE /v1/organizations/plugins/{plugin_id}/installation_settings/{target}`, and the plugin returns to the marketplace default.

For an organization-owned plugin, the organization-wide installation value resolves in order: the plugin's own organization-wide setting if one exists, then the default of its marketplace (the container it lives in), then `not_available`. The result is reported in `organization_installation_preference`. While that value comes from the marketplace default, the plugin shows `organization_installation_preference_inherited: true`, which lets you confirm the removal worked. Setting an organization-wide value again ends the inheritance.